To analyze hundreds of documents at once without writing technical prompts, a Hebbia user enters a query in natural language. Claude then generates the prompts that complex analysis needs and supplies detailed analysis of technical documents, while metadata and quick summaries come through Claude Haiku, whose version is not specified in Hebbia's Claude customer case study. The Hebbia tool where this happens is called Matrix.